# A Conversation About an Unexpected Request in Claude Tag

Two administrators at a Claude Enterprise organization use the beta Claude Tag API to manage a Bundle's domain entries, the rules that allow or block Claude's requests.

**Mira:** A `PUT` got through to `store.example.com`. Our allow entry for that host lists only `GET` and `HEAD`.

**Tomas:** That entry limits what it lets through on its own. A request with a different method still passes if a credential or another allow entry matches it. Have you seen the full set of entries?

**Mira:** Not yet. I'll call `GET /domains` under `https://api.anthropic.com/v1/organizations/claude_tag/bundles/{bundle_id}` and go through the paginated list. For any suspect, `GET /domains/{domain_id}` gives me that entry alone.

**Tomas:** Check `updated_at`. It's an RFC 3339 timestamp of the last change, and `created_at` shows when the entry was added. Look at `read_only` too, which is `true` for read-only entries, and at `match.condition`.

**Mira:** Can we add a condition ourselves?

**Tomas:** Not through the API. It's an extra Common Expression Language (CEL) condition on the request, `null` when there is none, and the API can't set it.

**Mira:** If we decide to shut the host off completely, I'd add a block entry with all seven methods.

**Tomas:** That would miss methods outside the seven, `PROPFIND` for example, because a block entry blocks only what it lists. Use `null`:

```json
{"match": {"hosts": ["store.example.com"], "methods": null}, "action": {"type": "block"}}
```

**Mira:** And if an overly wide allow entry is the cause?

**Tomas:** `POST /domains/{domain_id}` updates it and returns the result. `DELETE /domains/{domain_id}` removes it and returns its ID in `bundle_domain_id`.